# Design note: how the Claude Code sandbox runtime differs on macOS and Linux

`@anthropic-ai/sandbox-runtime` puts an entire process, such as Claude Code with its tools, hooks, MCP servers, and shell commands, inside the Seatbelt or bubblewrap isolation that the built-in Bash sandbox also uses. The package is a beta research preview whose configuration format may change. A team with mixed machines meets three platform differences.

**Dependencies.** macOS uses its built-in Seatbelt sandbox and needs no extra packages. Linux and WSL2 need `bubblewrap`, `socat`, and a `ripgrep` on the PATH from the distribution's package manager, because the standalone runtime resolves it there even though Claude Code bundles one.

**Runtime files directory.** Every platform needs write access to the project directory, `~/.claude`, `~/.claude.json`, and the directory for runtime files. With `CLAUDE_CODE_TMPDIR` unset, that last one is `/tmp/claude` on Linux and WSL2 and `/private/tmp` on macOS. The macOS path matters because `/tmp` is a symlink to it and Seatbelt checks the resolved path.

**Timing of built-in denies.** With no configuration, the runtime lets `denyWrite` override `allowWrite` and, at the project root, blocks writes to `.git/hooks`, `.mcp.json`, `.claude/commands`, `.claude/agents`, and shell startup files. It blocks `.git/config` too unless `filesystem.allowGitConfig: true` is set. The platforms enforce this list differently:

| | macOS | Linux and WSL2 |
| :- | :- | :- |
| When evaluated | At each write | Once, at launch |
| Nested copies | Covered | Best-effort shallow scan of those existing at launch |
| Created mid-session | Covered | Not covered, for example after `git init`, `git clone`, or scaffolding |

On Linux and WSL2 the project root is reliably covered, and the README's `mandatoryDenySearchDepth` section gives the scan's exact semantics.